**Making a Rust MCP client report its own name**

A Rust Model Context Protocol (MCP) client that identifies itself with the name and version of the `rmcp` crate has not been given an identity of its own. The fix is to describe the application with an `Implementation` value and pair it with `ClientCapabilities::default()`. The tutorial client on `rmcp` 3.4 names itself this way:

```rust
Implementation::new("mcp-client-rust", "1.0.0")
```

The capabilities go first and the implementation second as the arguments to `ClientConfig::new`, and the resulting `ClientConfig` is what opens the session.